Hoping to avoid an extra file, the developer of a bike-share support agent puts all the federation settings into environment variables in a GitHub Actions workflow. The run gets through planning, and then `terraform apply` fails.

The Anthropic Terraform provider on the Claude API needs a federation profile on GitHub Actions rather than the federation environment variables. A single `terraform apply` makes two connections, the first to plan and the second to apply. By default, the API accepts a GitHub Actions identity token just one time. The second connection depends on the access token that a profile saves.

The developer has the job save its identity token to a file, then writes a profile naming the rule, service account, organization, and that token file. It goes in the configuration directory as `configs/bikeshare.json`, and the workflow sets `ANTHROPIC_PROFILE` to `bikeshare`.